Field technicians photograph server racks, and an audit app sends the photos plus cabling records to Claude Mythos 5.2. The developer, at an organization verified for access, hopes to get each picture back with problem spots circled, along with one long written report.

Half of the plan fits. Claude Mythos 5.2 accepts text and images as input, so photos and records can travel together. Its output is text only, so no marked-up picture comes back; the app should ask for findings in words and draw any circles itself.

Two limits size the request. The context window is 1M tokens. Maximum output on a synchronous Messages API request is 128K tokens. A large set of records can go in, but a report that would run past 128K tokens has to be produced across more than one request.